`inferenceFoundryResource` is a Foundry key in the managed configuration of Claude Desktop on 3P (third-party), labeled "Azure AI Foundry resource name" in the app. It takes a string and is available since version 1.2581.0. Claude Desktop uses the resource name in it to construct the endpoint URL for Azure AI Foundry. The key is "Consent required", meaning that a value delivered by a bootstrap server applies by default only after the user approves it, unless machine-scoped device management set that server's address.